**Is there any way to get Claude to look up Ticketmaster events, or would I have to build that myself?**

You don't have to build it. Ticketmaster is listed as a plugin in the Claude marketplace on claude.com, at https://claude.com/marketplace/plugins/ticketmaster. Its tagline is "Search Ticketmaster For Events And View Tickets", which names the two jobs it is presented for: searching Ticketmaster for events and viewing tickets. To start using it, go to the Ticketmaster listing page and choose "Add to Claude", a link that opens in a new tab.